A farm-equipment dealer runs its service-manual assistant on Microsoft Foundry. The developer saw Foundry named as a stable platform for Claude's OpenTelemetry tracing and assumed that she could get spans for server tools, which only API tracing (spans emitted by the Claude API) provides.

The stable listing describes the feature as a whole, and API tracing has a shorter list. Alone or combined with SDK tracing (spans from the Anthropic SDK), it is supported on three platforms:

- Claude API
- Claude Platform on AWS
- Claude Models on Google Cloud (Anthropic managed)

Four more platforms are stable for the overall feature but are not listed for API tracing: Amazon Bedrock, Amazon Bedrock (bedrock-runtime), Claude Models on Google Cloud (Google managed), and Microsoft Foundry. To see server tool spans, she would need to run the assistant on one of the three.